**My serializer writes `"verdicts": null` when reviewers skip per-message rulings. Is that fine in a Safety Case response?**

No. In Enterprise Frontier Safeguards (beta), `verdicts` in a Safety Case response file is optional but never `null`, so drop the key when it's unused.

When you do send it, it's a list that judges messages separately. Each entry has an `item_id` and a `determination`, plus an optional `policy_category` when that determination is `violation`:

```json
"verdicts": [
  { "item_id": "msg_01XFDUDYJgAACzvnptvVoYEL", "determination": "no_violation" }
]
```

Covering only some of the messages is allowed. Every `item_id` has to belong to the Safety Case, and none can be listed twice.